**Q: As an admin, I have a rule that makes Claude Code ask before fetching any website. I'd like our approved sites to skip the prompt while everything else still asks. Possible?**

Yes, with `permissions.webFetchAllowRulesSkipAsk`. Claude Code 2.1.345, released on December 10, 2026, added it to managed settings. With this setting, Claude fetches the sites that you allow without asking, even if a rule makes it ask about all others. You can keep your broad ask rule in place and allow the sites you approve: fetches of those sites go ahead, and the remaining sites still prompt. It was added as a managed setting, so managed settings are where it goes.